Together, the setup token and the connect token of a Claude Enterprise MCP tunnel let their holder impersonate the tunnel stack's own proxy, `mcp-proxy`. A TLS-intercepting forward proxy that inspects all connections can read both of these tunnel tokens, and it can read your tunnel hostnames too. For that reason, revoke the setup token after setup is finished.